Ten dollars of list-price spend for a code review session in Claude Managed Agents is expressed as the string `"1000"`, since the figure is in cents. The currency code must be uppercase ISO-4217, and nothing other than `USD` is supported. Both values go inside `max_list_cost`, next to a `type` whose sole value is `"limit"`. The resulting object is the session budget, which Python code hands to `client.beta.sessions.create` through the `budget` argument.

```python
session = client.beta.sessions.create(
    agent=AGENT_ID,
    environment_id=ENVIRONMENT_ID,
    budget={
        "type": "limit",
        "max_list_cost": {"amount": "1000", "currency": "USD"},  # $10.00
    },
)
```